Requests arriving in an operations team's shared mailboxes can be handed to an AI agent that watches those mailboxes. Each incoming request gets sorted and routed, routine internal requests get answers drawn from systems of record, and items nearing their deadline go up to the team as escalations. Anthropic presents this under the title "Handing shared-inbox triage to an agent" in its guide "The AI Investment Firm", among the middle-office use cases.